Clearing the old key by hand is unnecessary when TypeScript code copies a Claude API client onto an authentication token in `@anthropic-ai/sdk` v1. Earlier code paired the token with `apiKey: null`, and the shorter form now gives a copy that uses the token:

```typescript
// Before
client.withOptions({ authToken, apiKey: null });

// v1
client.withOptions({ authToken });
```

The copy doesn't end up with two credentials, since the one handed to `withOptions` replaces the one that the source client had.